A marketing operations specialist at a home goods store is writing a reference sheet for her team. She wants the exact names of the actions an AI assistant can call when a teammate asks it to set up, look up or remove a promotion.

The team uses the Attentive MCP server, which connects an Attentive account to Claude and other AI assistants. The tools on its Claude marketplace listing include nine for campaigns, which she can group by prefix:

- Create: `create_campaign`, `create_campaign_message`, `create_campaign_message_group`
- Delete: `delete_campaign`, `delete_campaign_message`, `delete_campaign_message_group`
- Get: `get_campaign`, `get_campaign_message_group`, `get_campaign_metrics`

Campaigns, campaign messages and message groups each have both a create tool and a delete tool. Her sheet should also note that the server instructs AI assistants to request the user's confirmation before creating or changing content, scheduling sends, or changing live programs.